**The `content` array from `claude-opus-5-6`**

The `content` array of a Messages API response from `claude-opus-5-6` has no fixed layout. Thinking is on by default for this model, so the array can begin with a `thinking` block, which includes a `signature`, and continue with a `text` block:

```json
"content": [
  {"type": "thinking", "thinking": "", "signature": "EosnCkYICxIMMb3LzNrMu..."},
  {"type": "text", "text": "C"}
]
```

On a simple question, Claude might skip thinking, and then the `text` block is alone. The answer's index changes between these cases while its `type` doesn't, so select on `type`.